**Claude Code version pinning for the self-hosted Agent Proxy**

Each Claude Code version pins exactly one version of the self-hosted Agent Proxy, together with that version's SHA-256 hash. Claude Code downloads the pinned proxy version when it is missing, and it refuses a copy whose hash differs from the pinned one. For this reason, the Agent Proxy is updated by updating the Claude Code that it runs from. A running proxy keeps its current version until it restarts, even after Claude Code has been updated.